**From a quick chart to something the team can use**

During a planning week, Aisha, a marketing manager at a travel company, sketches a set of campaign charts in Claude. Her director likes them and asks for a version the whole team can open and explore, with current data.

Omni Analytics, an AI analytics platform in the Claude Marketplace, describes a path for turning prototype dashboards into governed, shareable apps. According to Omni, a user quickly builds a dashboard in Claude and then turns it into a live, interactive Omni app. That app can also be brought back inline with Claude. Aisha would start from the dashboard she prototyped in Claude, convert it into an Omni app to share with her team, and later bring the app back inline in Claude when she works with it there.